Conventions, instructions and background that Claude Code should have every time a session starts on a project belong in a markdown file named CLAUDE.md. A team whose repository already keeps an AGENTS.md for other coding agents has an alternative, since Claude Code is able to read that existing file instead of a CLAUDE.md.